**My C# service already knows which policy each custom tool has. Can it decide once at startup instead of inspecting every Claude Managed Agents event?**

No, the check belongs on each individual call, and it comes before you execute anything. A tool's permission policy is only the rule; the outcome is reported on the call. With `auto`, for instance, the server determines for every call whether to allow it, deny it or ask you.

In C# the field to read is `EvaluatedPermission`, the same spelling Go uses. Java and PHP call it `evaluatedPermission`, and the API name is `evaluated_permission`. Branch on its three values: run the tool and send the result for `allow`, approve or deny first for `ask` (running only if you approved), and skip the call for `deny`. Also skip calls that closed before you ran them. Permission policies are a beta feature.